The Claude Tag API carries two conditions of use. Its status is beta, with the beta header `experimental-claude-tag-2026-10-21`, and it is available to Claude Enterprise organizations only. Both conditions apply to its domain entry operations, which create, list, read, update, and delete the rules in a Claude Tag Bundle that allow or block Claude's network requests to named hosts.